Cloud scheduled tasks are handled per product in Anthropic's Compliance API. A run of a Cowork task appears as a remote session, meaning a session in the cloud, with the same owner as the task, and its `scheduled_task_id` field names the task whose run started it. A run of a Claude Code cloud scheduled task is a Claude Code cloud session, which the session endpoints usually don't return. They can return it when the run belongs to a project in the new projects experience (beta coverage), where the `project_ids[]` filter is relevant.